An organization that wants to keep Claude away from presentations carrying certain labels can do so on an Enterprise plan. Once the control is on, the Claude for PowerPoint add-in declines to work with any deck whose label is blocked. Attachments are covered too: a file with a blocked label is not uploaded. The labels in question are Microsoft Purview sensitivity labels, and the control is sensitivity label blocking in Claude.